How much weight an account signal deserves depends heavily on when it happened: something observed yesterday counts for far more than something observed 6 months ago, so the timestamp of a signal should always be recorded. This emphasis on recency is the first interpretation principle in signals-guide.md, the "Common Room Signal Types — Interpretation Guide" that comes with the Common Room plugin's account-research skill.